**A teammate has moved to another project, and I'd like my script to take them out of our workspace. Which Claude API call handles that?**

Delete Workspace Member handles it. Send a DELETE request to that member's path:

```
DELETE /v1/organizations/workspaces/{workspace_id}/members/{user_id}
```

Fill in `{workspace_id}` with the ID of the Workspace and `{user_id}` with the ID of the User you are removing. The Claude API uses this same path for Get Workspace Member (GET) and Update Workspace Member (POST), so the DELETE method is what selects removal. Of the five operations in the Workspace Members resource, this is the only one that uses DELETE.